# Which Claude Code switch fits the need? Four options touched by 2.1.336

Claude Code 2.1.336 (December 3, 2026) added or changed the effect of several settings and variables. Start from the situation and pick the matching one.

**You want an Enterprise Admin Console organization's settings to apply, but some people still use API keys or tokens.** Choose the managed setting `allowedAdminConsoleOrgUUIDs`, new in this release. It applies the organization's settings once the user has signed in and keeps API keys and tokens allowed, which `forceLoginOrgUUID` does not.

**Background shell commands in an Agent SDK or cloud session hit their time limit too soon.** Set `BASH_DEFAULT_BACKGROUND_TIMEOUT_MS`, also new in 2.1.336, to lengthen the default limit. It is the wrong tool for a slow foreground command, because foreground timeouts stay as they were.

**You run Claude Code on Windows and do not want Bash commands split.** Use `disableWindowsBashCommandSplit`, which turns the command split off. This became relevant to more people in 2.1.336, when the long-command, path-hint and working-folder Bash fixes of 2.1.335 were extended to Team, Enterprise and API key users.

**You are considering `CLAUDE_CODE_DISABLE_NONESSENTIAL_TRAFFIC` and work in VS Code.** Weigh two effects that the release brought to the extension. Voice dictation became unavailable while the variable is set. Cloud sessions can also be refused once a chat has started; the way around that is to open them on claude.ai/code. Someone who relies on dictation in VS Code has to leave the variable unset to keep it.